A clinical fellow drafting his first protocol plans to analyze one outcome in several ways and has five lab measures that all raise the same statistical questions. He worries about false positives and about repeating the same paragraph five times. Section 9.4.3 of the FDA clinical protocol template, part of the clinical-trial-protocol skill in Anthropic's anthropics/healthcare repository, addresses both.

When there is more than one primary endpoint, or more than one analysis of a particular endpoint, the protocol should state the statistical adjustment used for Type I error criteria. If no adjustment is made, it should give reasons why one was considered unnecessary. As for repetition, the template notes that "the statistical approach for endpoints with the same analytic issues can be described as a group." He states his adjustment and writes one shared description for the five lab measures.